`ZoomMtg.BreakoutRoom` is the namespace for breakout room methods in the Zoom Web SDK. Its methods take an options object containing a `success` callback and an `error` callback. One of them, `getBreakoutRooms`, delivers the meeting's rooms in `response.result.rooms`, where every room carries a `boId` (the room ID) and a `name`. The Breakout Rooms reference of the Zoom plugin for Claude gives this example:

```javascript
ZoomMtg.BreakoutRoom.getBreakoutRooms({
  success: (response) => {
    const rooms = response.result.rooms;
    rooms.forEach(room => {
      console.log(`Room ID: ${room.boId}, Name: ${room.name}`);
    });
  },
  error: (error) => console.error('Error:', error)
});
```